**Custom tools as the data path in a Claude Managed Agents fraud reviewer**

Claude Managed Agents runs the agent loop and its sandbox on Anthropic's side. The Claude Cookbook's fraud review agent, written in Python, gives such an agent access to MongoDB Atlas through custom tools. When the agent calls one, the session pauses, the host application runs a handler, and the JSON result goes back to the agent. All of the `pymongo` code executes in the host's own process and none of it in the sandbox, so the agent never touches the database or sees its connection string.

A custom tool is declared as a dict with four keys: `"type": "custom"`, a `name`, a `description`, and an `input_schema` written in JSON Schema.

```python
{
    "type": "custom",
    "name": "get_transaction",
    "description": "Fetch the full transaction record under review.",
    "input_schema": {
        "type": "object",
        "properties": {"transaction_id": {"type": "string"}},
        "required": ["transaction_id"],
    },
}
```

The example's `TOOLS` list holds six of these declarations: `verify_mandates`, `get_transaction`, `hybrid_search_similar_frauds`, `detect_fraud_ring`, `record_decision` and `escalate`.

Descriptions also carry instructions about order. The agent reviews agent-initiated payments, which come with AP2 (Agent Payments Protocol) mandates, the signed credentials proving that a user authorized a payment. The `verify_mandates` tool accepts a `transaction_id` and checks the Checkout Mandate and Payment Mandate JWTs for signature, constraints and double-spend. Its description says to run it first and to reject immediately if the result has `valid=false`, `constraints_satisfied=false` or `double_spend_detected=true`.